Zoom RTMS, the flow that streams media from Zoom to an app over WebSockets, uses a different app type depending on the product. Meetings and Webinars both use a General App (OAuth). Video SDK uses a Video SDK App (SDK Key/Secret). The product comparison in the Zoom plugin for Claude, a partner-built plugin in anthropics/knowledge-work-plugins, lists the protocol after connecting as identical for all three.